A general counsel keeps hearing the same questions from her finance chief: when does a case call for setting money aside, when does the board hear about it, and who may approve a deal? She wants Claude to hold those lines too. Pillar 1 (Risk calibration) of the in-house path of the `/cold-start-interview` skill, in the litigation-legal plugin (GitHub repository anthropics/claude-for-legal), records them under two headings.

Materiality thresholds (2–3 min) cover the reserve trigger, the disclosure trigger, board/audit committee and GC-only escalation. A reserve memo template or a disclosure checklist can be shared here as a seed document, an example of the company's own materials.

Settlement authority (1–2 min) covers the dollar ladder and any special carve-outs. The skill's example of a carve-out is structural relief requiring the board regardless of the dollar amount.